Shop, the Claude marketplace plugin for finding and buying products, includes five tools whose names end in `_spend_request`. They are `create_spend_request`, `get_spend_request`, `update_spend_request`, `cancel_spend_request` and `complete_spend_request`. Among all the tools that Shop lists, `cancel_spend_request` is the only one whose name begins with cancel. The spend-request tools appear at the end of the plugin's tool list.